How was this model tested for safety, and what was decided about releasing it? A product manager at a company that monitors railway signaling networks puts those two questions to her developer, who plans to build an incident review helper on Claude Mythos 5. So far he has sent her a table of token limits and prices, which answers neither.

The document that matches her questions is the system card for Claude Fable 5 and Claude Mythos 5, at https://www.anthropic.com/claude-fable-5-mythos-5-system-card. It has two subjects: the safety evaluations of these models and the deployment decisions made about them. Her first question maps to the evaluations and her second to the decisions. He should also tell her that Claude Mythos 5 is available only to verified organizations, so the company requests access by applying to the Anthropic verification program that covers its use case.